The new Projects is a version of projects in Claude where Claude runs related work as parallel threads, meaning several lines of work that proceed side by side. The Claude changelog announces that the new Projects is now in beta on Team and Enterprise plans, so those are the two plan types named in that entry.